Prompt caching and lower effort might both be candidates for a Claude API project, yet the first is a free win that leaves quality alone and the second is a tradeoff against intelligence. A reader also needs each option's savings ceiling, expressed only in the unit tier its data supports, and whether that data was measured, taken from usage logs, or estimated from code. `/claude-api cost-optimize` records these details, one lever per row, in its ranked shortlist.